Lucia, an engineering director, has to decide which parts of a modernized booking system are ready. She wants one clear answer per part, and she wants to know how that answer was reached.

In the code-modernization plugin for Claude Code, the `modernize-verify` command gives each module one verdict. There are three possible values: PROVEN, PARTLY PROVEN and NOT PROVEN. According to the changelog for version 1.0.0, the verdict is computed by a script, and the script works from files it parses itself. Lucia can therefore read down her list of modules and find exactly one of the three labels beside each. To get the verdicts, her team runs `modernize-verify`, which also re-runs the tests from clean and tries inputs nobody used.